**Memory in scheduled Cowork tasks**

Memory was extended to scheduled Cowork tasks that are not in a project with Claude Desktop v4.23118.0 (2026-11-05), in third-party deployments. When memory was on, those tasks could read what Cowork remembers. The access went one way: a scheduled task of this kind did not save new memories.